**Clear and sessions that are already running**

The Clear button under Monitoring in Organization settings > Data and privacy removes Cowork's OpenTelemetry collector settings, but it doesn't immediately silence work in progress. Chats and cloud sessions that are already running can keep sending events, with content, until they stop running. They can send those events even to a collector that is saved in the meantime. Cowork sessions that already started on a user's computer can keep sending events to the removed collector. Cowork monitoring is available on Team and Enterprise plans.